**A Claude Code session in order: where hook events fire**

Hooks are event-driven automation scripts that Claude Code runs when specific events occur. The hook-development skill in Anthropic's plugin-dev toolkit describes each event, and several of them can be placed along the life of one session.

**The session begins.** SessionStart fires here, and its job is to load context and set the environment. It also has a special capability: a hook can persist environment variables by appending lines to the file named by `$CLAUDE_ENV_FILE`, a variable available to SessionStart only.

```bash
echo "export PROJECT_TYPE=nodejs" >> "$CLAUDE_ENV_FILE"
```

**The user submits a prompt.** UserPromptSubmit runs at this moment and can add context, validate the prompt, or block it. The skill's example is a prompt-based hook, meaning one where an LLM makes the decision, that checks whether the prompt discusses auth, permissions, or API security and returns relevant warnings.

**Claude sends a notification.** The Notification event executes whenever this happens, and it is used to react to user notifications.

**A subagent considers stopping.** SubagentStop executes at this point to ensure that the subagent completed its task. It resembles the Stop hook, which checks completeness when the main agent considers stopping, but it applies to subagents.

**Context is about to be compacted.** PreCompact runs before context compaction, and a hook on it adds critical information to preserve.

**The session ends.** SessionEnd fires last, and the skill names three uses for it: cleanup, logging, and state preservation.

Only the first and last entries mark fixed ends of the session; the events in between fire when their triggering conditions arise.